**How `total_cost_usd` and `costUSD` are computed**

`total_cost_usd` and `costUSD` in the Claude Agent SDK are calculated locally. The SDK uses a price table bundled at build time, unless a `modelPricing` table is in effect. Because of this, the values can drift from what is actually billed in three situations: pricing changes, the installed SDK version does not recognize a model, or billing rules apply that the client cannot model. The fields suit development insight and approximate budgeting, not end-user billing.